**Briefing: what a team receives from synthesize-research**

*Subject.* The synthesize-research skill belongs to the product-management plugin in Anthropic's GitHub repository anthropics/knowledge-work-plugins. This briefing describes its written output and the offers that follow.

*Structure of the document.* The synthesis opens with a Research Overview stating methodology, research questions and timeframe. Key Findings comes second. The remaining parts are User Segments / Personas, Opportunity Areas, Recommendations and Open Questions.

*Segments.* The User Segments / Personas part is conditional: it is written if the research reveals distinct user segments. Each segment gets a name and description, its key characteristics and behaviors, and its unique needs and pain points. A size estimate is added if data is available.

*Opportunities.* Opportunity Areas are drawn from the findings and address three matters: which user needs are unmet or underserved, where current solutions fall short, and what new capabilities would unlock value. Potential impact sets their order.

*Actions.* Recommendations say what to build, what to change or what to investigate further. They are tied back to specific findings, and their order depends on both impact and feasibility.

*After delivery.* The skill tells Claude to ask whether any findings need more detail or different framing. Claude is also told to make three offers. It can generate artifacts such as persona documents, opportunity maps and research presentations. It can create follow-up research plans for the open questions. It can draft product implications, meaning how the findings should influence the roadmap.